**The `action_instances` WebSocket message**

`action_instances` is a server-to-client message type in the Actions Specification (v2) of the email-agent demo, part of the `claude-agent-sdk-demos` repository. It travels over WebSocket and delivers an array of `ActionInstance` objects, which are action templates the chat agent has filled with parameters, along with a session ID. On receiving it, the frontend renders the instances as interactive buttons.

```typescript
// server → client
{
  type: "action_instances",
  actions: ActionInstance[],
  sessionId: string
}
```